Yusuf is writing input validation for an internal tool where colleagues rename and annotate their automated agents. He needs the exact limits and has to decide what a blank box means.

His tool calls the Update Deployment endpoint of Claude Managed Agents (`POST /v1/deployments/{deployment_id}`, beta header `managed-agents-2026-04-01`), which edits a configured agent instance called a deployment. The human-readable `name` must be non-empty and fits 256 characters at most. The `environment_id`, identifying the environment where sessions run, has a maximum of 128 characters. Neither can be cleared, so an unchanged or blank entry should be omitted from the request, which preserves the stored value.

The `description` is looser: it holds up to 2048 characters, and an empty string or null clears it.

```json
{"name": "Daily order report", "description": ""}
```